**Why Claude Code may not be using your subscription**

Having an active subscription doesn't guarantee that Claude Code's requests use it. An API key present in the environment can be sent in its place, and if that key belongs to a disabled organization, the API rejects the request. Two places can introduce such a key: an export in your shell profile and a `.env` file that gets loaded. The variable to look for in both is `ANTHROPIC_API_KEY`.